`JsonField`, the Anthropic Java SDK's holder for a response property's raw JSON value, has methods that report the property's state. `isMissing()` is true when the JSON response lacks the property. `isNull()` is true when the property was set to literal null. `asString()` returns an `Optional<String>` and checks whether the value came as a string, while `asNumber()` and `asBoolean()` make the same check for their own types.

```java
import java.util.Optional;
import com.anthropic.core.JsonField;

JsonField<String> id = client.messages().create(params)._id();

if (id.isMissing()) {
    // The property is absent from the JSON response
} else if (id.isNull()) {
    // The property was set to literal null
} else {
    Optional<String> jsonString = id.asString();
}
```